Hana, a site reliability engineer, is writing a report of Claude Managed Agents deployments that stopped after a failed run. She looks for the kind of failure one level below the pause explanation and does not find the error types there.

She is one level short. In the `anthropic_beta_deployments` data source of the Anthropic Terraform provider, which is in public beta, `items.paused_reason` explains why a deployment is paused. Its `error` block, `items.paused_reason.error`, contains another nested attribute that is also called `error`, and this inner one holds the failed run's error. The specific error type is found under the doubled path:

```
items.paused_reason.error.error
```

The repetition is part of the schema. An individual type such as `file_not_found_error` has the full path `items.paused_reason.error.error.file_not_found_error`, and everything along that path is read-only.